Who supplied a certificate determines which Secret it's in on a Helm install of an MCP tunnel for Claude Enterprise. A CA (certificate authority) and server certificate stored by setup are in `mcp-tunnel`. A CA of your own is in `tunnel-ca`, and a server certificate of your own is in `tunnel-tls`. Tokens are kept apart, with the setup token in `tunnel-setup` and the connect token in `tunnel-connect`. Swapping the connect token or your own CA gives its Secret a different name.